**Full tool list for the Affinity MCP server?**

The Affinity MCP server, which connects Claude to the Affinity by Canva desktop app, provides eleven tools. Its Claude marketplace listing gives them in this order:

- `execute_script`
- `render_spread`
- `render_selection`
- `list_sdk_documentation`
- `read_sdk_documentation_topic`
- `search_sdk_hints`
- `list_library_scripts`
- `read_library_script`
- `save_script_to_library`
- `add_sdk_hint`
- `report_sdk_issue`

Going by their names, the eleven fall into three groups: four concern scripts, two concern rendering and five concern the SDK. The server that provides them runs locally on your device and is only active when Claude desktop and Affinity are both running.